A beekeeping cooperative's app collects hive inspection reports. One of its functions receives an already opened binary file, and the developer assumes she has to look up the file's location on disk before she can send it to Claude Platform.

She doesn't. In the Anthropic Python SDK, the `file` argument of `client.files.upload()` accepts three forms: a `PathLike` object such as `pathlib.Path`, a `BinaryIO` file-like object, or a tuple of three items. The tuple's order is `(filename, content, content_type)`: name first, then the content, then its type. Her open binary handle is a `BinaryIO` object, so it can be passed as it is.

```python
from pathlib import Path
from anthropic import Anthropic

client = Anthropic()

client.files.upload(file=Path("/reports/hive7.txt"))  # PathLike

with open("/reports/hive8.txt", "rb") as handle:
    client.files.upload(file=handle)  # BinaryIO

client.files.upload(file=("hive9.txt", b"queen seen", "text/plain"))  # tuple
```